In her capacity plan for a subtitle-editing service, an engineer subtracts all traffic that film studios will soon pay for themselves. She reasons that those requests will move to the studios' accounts and free up room under her own limits.

That subtraction is wrong. Linked billing, a beta feature of Claude Platform OAuth, changes who Anthropic charges for a Claude API request, but the request still runs in the organization of the operator, the company that runs the app. Her rate limits, usage tier, model access, and service tier govern every request billed to a studio, and so do her data retention and encryption keys.

She should plan for total traffic against her own rate limits, whoever pays, and offer only models that her own organization can access.